**Exact steps to get a code review out of Claude's Python orchestration mode example?**

Change into the root of the repository, then pass the review request as the argument:

```bash
python orchestration_mode.py "Review this repository for flaky tests and propose fixes."
```

The starting location matters because the agents work in the directory you launch from. Orchestration mode is a session-level switch under which the model fans substantive tasks out to parallel subagents, so several agents will operate there at once. Their bash tool runs model-written commands directly on your machine with no sandbox. Pick a directory and an environment you are comfortable exposing, and remember that the fan-out multiplies token usage, since one request can spawn many subagent conversations.